An online shop owner asks Claude for a Home Screen tile with today's payments, and it reads "Can't use Stripe."

Custom widgets in Claude for iOS (beta on Pro, Max, and Ultra) are blocked from some apps, and a widget that needs one says so. A widget can't use:

- Claude Docs, including documents and sheets (Google Sheets works)
- Claude Data
- Most finance, health, or fitness apps, such as QuickBooks, TurboTax, Credit Karma, Stripe, and Strava
- Zapier, Square, and Amazon Selling Partner
- Connectors that start Claude Code sessions

Finance, health, or fitness information can still reach a widget through a connector she adds herself, a website, or an email. If her sales figures arrive in a daily email, that is a route her widget could use. Square is blocked as well.